**Anything extra to set for Microsoft Entra ID?**

*I've wired self-hosted Claude Managed Agents to Okta before. This deployment uses Entra ID.*

Entra ID behaves differently in two places, and both related settings belong in the issuer entry under `auth.issuers`:

```yaml
subject_claim: oid
groups_claim: roles
```

Set `subject_claim: oid` because Entra ID gives a person a different `sub` in every client application. With the default, the server would record one person as several creators.

The second line is one of two remedies for Entra ID omitting the `groups` claim when a person belongs to many groups. It makes the server read app roles, which you assign to people in Entra ID, in place of groups. Alternatively, have Entra ID emit only the groups assigned to the application.